**Leaving one organization out of a parent-level project report (Java and PHP)**

*Our Java service and a PHP dashboard both use the parent organization's key to filter by project. Both get a `400` because one organization they read has no access to project tags. Can we skip it?*

Yes. In the Usage and Cost Analytics API's beta reports by project (beta header `analytics-usage-cost-2026-08-24`), list the other organizations in `organization_ids`. The capitalization differs between your two SDKs:

| Client | Parameter |
| --- | --- |
| Java | `organizationIds` |
| PHP | `organizationIDs` |
| C# | `OrganizationIds` |
| Go | `OrganizationIDs` |
| curl | `organization_ids[]` |

This fixes that one cause only. The other rules for parent organizations still apply to the request after you add the list.